Passing `--yes` to `ant apply` skips the approval question, so the planned changes are applied straight away. `ant apply` is the `ant` CLI command that keeps Claude API agents, environments, skills, memory stores, deployments and vaults in sync with files in a repository. At an interactive terminal it shows a plan and waits for an answer. With no terminal attached, which is the normal state of a CI runner, nobody can give that answer, and `--yes` becomes mandatory for applying anything. Omit it there and the command only prints the plan, then stops.

```bash
ant apply --yes .
```